A campsite reservation assistant gets three speed edits in one session. Later the developer decides that the second should go while the others stay, and she dreads untangling them by hand.

With `/claude-api latency-optimize`, the edits to her Claude API application are arranged for this case. They remain uncommitted, and they are applied one change at a time or each as its own patch, so any single one can be reverted alone. She removes the second and the other two are unaffected.

Being present in the working tree gives an edit no special status. Each one is a proposal until it has been measured. Her repository history and current branch also stay under her control, because the workflow neither commits nor switches branches without asking her first.